**Declaring Claude Managed Agents tools in Terraform**

*We manage infrastructure as code. Can I translate the API's toolset JSON straight into HCL, with `type` and `name` fields?*

The Terraform provider uses a different shape. For Claude Managed Agents (beta), the built-in toolset goes in the `tools` argument of an `anthropic_beta_agent` resource, and both the toolset and each tool appear as keys:

```hcl
tools = [
  {
    agent_toolset_20260401 = {
      default_config = { enabled = false }
      configs = [
        { bash = { enabled = true } },
      ]
    }
  },
]
```

Here `default_config` sets the baseline to off and the `bash` entry overrides it. To disable a single tool instead, leave out `default_config` and write an entry like `{ web_fetch = { enabled = false } }`.